The clinical-trial-protocol skill in Anthropic's anthropics/healthcare GitHub repository keeps baseline comparisons between treatment arms purely descriptive. Its Step 4 reference, which covers protocol operations and statistics, instructs "NO statistical testing between arms" for the baseline characteristics table in Section 9.4.5, and no p-values are presented there. The reference states its rationale as "Randomization ensures balance; hypothesis testing at baseline is inappropriate."